**Interactive bots, recording and moderation in Zoom**

Interacting with a Zoom meeting by chat or reactions, controlling local recording, showing up in the participant list, and processing your own meetings are the cases in which the Zoom plugin steers developers away from an RTMS (Real-Time Media Streams) bot. Its RTMS example, published in Anthropic's knowledge-work-plugins repository, sums up the use case as "Interactive bots, recording, moderation" and recommends a Meeting SDK bot for it.